**Reaching the older of two helpers with one name**

Hiro is translating an app's interface text with Claude Code. A helper named `translator` is still working on the German strings, but a second helper was spawned for French and took the same name. He needs to send a glossary correction to the German one.

These helpers are subagents, assistants with their own context windows, and Claude messages them with the `SendMessage` tool. Its `to` field accepts a name or an agent ID. The name now reaches the newer agent, so Claude reaches the earlier agent, while it's still running, by addressing it with the agent ID it received when it spawned that agent.

```text
Send this glossary correction to the earlier translator agent, using its agent ID
```

Hiro can also ask Claude for the ID to reference it explicitly.